**Losing a cache entry as a Claude conversation grows by 20 blocks**

Once a conversation grows enough that its cache breakpoint lands 20 or more blocks past the last cache write, the prior entry falls outside the lookback window of Claude prompt caching. The remedy is multiple cache breakpoints, set with `cache_control` on individual blocks of a Messages API request. Two other situations justify them: caching sections with different update rates separately, such as stable system instructions alongside RAG (retrieval-augmented generation) context that changes daily, and controlling explicitly what is cached to optimize cost. Otherwise one breakpoint is normally sufficient.